A payments-dashboard team has someone start the code-review agent by hand each morning and type the same opening instruction. They want it to run overnight on a schedule kept in the repository.

A deployment file for `ant apply` (`ant` CLI 1.30.0 or later) covers this. It is a Markdown file in `deployments/`. The frontmatter is the request body for creating the Claude API deployment, and the prose underneath becomes the message that starts each session. Their `deployments/nightly.md`:

```markdown
---
name: Nightly review
agent: ../agents/reviewer.md
environment_id: ../environments/cloud.yaml
schedule:
  type: cron
  expression: "0 3 * * *"
  timezone: America/Los_Angeles
---

Review any open pull requests. Start with the oldest.
```

The cron expression means 3:00 each day in the `America/Los_Angeles` time zone. The `agent` and `environment_id` values are relative paths to the files for those resources, which `ant apply` replaces with real IDs.